Step 2 of the Skill Creation Process in the plugin-dev plugin's skill-development skill is "Planning the Reusable Skill Contents". Each concrete example of the skill's use is analyzed in two ways. The first is considering how to execute the example from scratch. The second is identifying which scripts (executable code), references (documentation loaded as needed) and assets (files used in output) would help when the workflow is executed repeatedly. The step produces a list of reusable resources to include in the skill.